**How to produce an inventory report of a Claude Tag Bundle's repositories**

An inventory report shows which GitHub repositories a Claude Tag Bundle lists for Claude to use from Slack. It relies on the Claude Tag API, a beta that is restricted to Claude Enterprise organizations. Of the two operations on the Bundle repositories endpoints, get and update, the report needs only get.

1. Put an Enterprise Admin API key with the `read:claude_tag` scope in `ANTHROPIC_API_KEY`, and find the Bundle's `capp_` ID.
2. Fetch both lists in one request with the Python SDK:

```python
client = anthropic.Anthropic()

result = client.beta.organization.claude_tag.bundles.repositories.retrieve(
    "capp_011CZkZjLP1cWxj5EtMmdgbq"
)

for repository in result.repositories:
    print("write access:", repository)

for repository in result.read_only_repositories:
    print("read-only:", repository)
```

3. Annotate wildcards. An `owner/*` entry like `acme-labs/*` covers every repository that Claude's GitHub App reaches in that GitHub organization, including ones it reaches later.
4. Title the output "listed repositories" and avoid calling it an audit. Some of a Bundle's GitHub access shows up in neither the write access list nor the read-only list, so the two lists together aren't a complete account.
5. Handle a blank result with care. If both loops print nothing, write "no listed repositories" and not "no access", because a Bundle with two empty lists may still reach repositories the lists leave out, such as those of a personal account.
6. When the lists differ from the previous report, consult the Claude Tag Activity Feed, where a change to a Bundle's repositories records an event.